**Q: We don't have BlackRock Advisor Center or anything like it hooked up. Will Claude estimate volatility or a stress scenario from the holdings during a rebalance review?**

The instructions forbid it. With no portfolio analytics platform connected, the portfolio-rebalance-review skill in Anthropic's Claude for Financial Advisors plugin skips Step 2b (Portfolio Analytics) entirely and carries on unaffected. No figure is marked "pending" because of the skipped step. Claude is also told not to work out any volatility, stress, scenario or risk-driver figure itself, whether from assumed sensitivities, asset-class rules of thumb or the holdings, and not to put a substitute table in that spot. One thing is permitted: a figure that another connected system returns itself may be quoted, attributed to that system and paired with its governing reference.